Sofia, a research assistant at an investment firm, has a table of tech news articles and isn't sure which part of each one should become searchable, or how to process every row without writing a loop. The Claude Cookbook tutorial "How to build a RAG system using Claude and MongoDB" (March 2024) embeds the `description` field of each article. An embedding is a vector that represents the text for similarity search, and the tutorial's Python function `get_embedding` obtains it from VoyageAI's `voyage-large-2` model.

One pandas line covers the whole DataFrame `combined_df`:

```python
combined_df["embedding"] = combined_df["description"].apply(get_embedding)
```

`apply` runs `get_embedding` on every description, and the vectors land in a new column called `embedding`. That name matches the `path` value in the tutorial's MongoDB vector search index.